The Zebra BI plugin's listing in the Claude marketplace names six skills. They are chart-from-data, data-source, data-story, excel-visual, story-artifact and story-brand. The listing places them under "What's included" alongside the Zebra BI MCP connector, and it describes the plugin as that connector bundled with the skills that put it to work.